**The `get_weather` agent loop, turn by turn**

The `get_weather` demo is a small Claude API agent loop that asks `claude-sonnet-5`, "What should I wear in Austin today?" and offers a mock weather tool. Claude can't know the current weather on its own, so turn one ends with the stop reason `tool_use` and a request for Austin's weather. The developer's code returns the temperature and conditions (95F, sunny). Turn two ends with `end_turn`, and Claude recommends something light and breathable. The whole run takes two API calls, one tool execution and one final answer.